**A status answer that needs no guessing**

Halfway through a background eval of a Claude-powered app, the user wants to know whether there is time for a coffee. In `/claude-api hillclimb` the reply comes straight from the runner, which reports the amount finished and an estimate of seconds left at 30-second intervals. The eval scaffold prints this as `k/N done ... ~Ns left`, and a single line relaying it is the right length of answer. A copy is kept on disk in `vN/progress.txt`.